**Whose 9am a Claude Code cron schedule refers to**

If Claude Code runs in a container set to a different time zone than the one you're in, a task scheduled for 9am follows the container's clock. The cron expression `0 9 * * *` means 9am wherever Claude Code is running, because session-scoped scheduled tasks use the time zone of the host machine or container.